A team lead wants the whole test suite for her team's code-review plugin to run with two of Claude Code's built-in tools, `Agent` and `TaskStop`, out of Claude's reach. She does not want to edit dozens of case files, and she wants visible confirmation that the change took effect.

One option on `claude plugin eval`, the Claude Code command that runs and scores a plugin's test cases, does this. From the plugin's root directory she runs:

```bash
claude plugin eval . --disallow-tools Agent TaskStop
```

Both tools disappear from every case in the run. For confirmation, the output prints the line `Removed from Claude's tools in every case` and lists both tool names after it. The names must be exact, the `.` target must come before the option, and the feature needs Claude Code v2.1.299 or later.